**Rollout checklist: one bash tool integration, several platforms and models**

Use this list when an application that runs shell commands for Claude through the bash tool (`bash_20250124`) is about to ship on more than one platform or model.

**Platform**

- [ ] Each target is one of the supported seven: Microsoft Foundry, the Claude API, Claude Platform on AWS, Amazon Bedrock, Amazon Bedrock (bedrock-runtime), or Claude Models on Google Cloud in its Anthropic managed or Google managed form.
- [ ] Calls use the Messages API (`/v1/messages` with the `bash` tool), where the tool is available for all models.

**Fixed token overhead**

- [ ] Estimates use the right definition size for each model:

| Model group | Input tokens for the bash definition |
| --- | --- |
| Claude 4.6 and earlier | 244 |
| Claude 4.7 and later | 325 |
| Claude Mythos Preview | 325 |

- [ ] A separate line covers the tool use system prompt, which is set per model and applies as soon as any tool is present in a request.

**Variable tokens**

- [ ] Estimates allow for stdout and stderr from commands, for error messages, and for large file contents returned to Claude.

**Data handling record**

- [ ] The tool is described as client-side, running in the developer's own environment.
- [ ] Zero data retention is recorded as eligible, with the note that restrictions apply to Covered Models.
- [ ] HIPAA readiness is recorded as eligible.

**Execution safety**

- [ ] The shell runs in a container or virtual machine under the least-privileged user that can do the work, and every command is treated as untrusted input.